Mainframe specialist Gerald cannot compile his agency's old benefits programs on his laptop and assumes a rewrite is therefore off the table.

The readiness verdicts in the code-modernization plugin's modernize-preflight command say otherwise. `transform` and `reimagine` also need Check 3, the build toolchain check, green for the target stack. A red legacy toolchain is Ready-with-gaps, not Not-ready, because equivalence falls back to recorded traces instead of dual execution, which is normal for code with no local runtime.

Other commands have their own bars. `assess`, `map` and `extract-rules` need Checks 1–2 (stack detection and analysis tooling) mostly green and few missing includes. `brief` needs no tooling, only the discovery artifacts, plus `DELTA_CATALOG.md` for a same-stack uplift. `harden` needs Check 2 plus any stack-specific SAST tooling found. Gerald's priority is a target stack that builds on his machine.